A product manager at a chess-coaching app keeps asking engineering whether the company has been accepted yet, and engineering keeps searching old email threads for an answer. The company serves Claude to chess clubs through Amazon Bedrock and has applied to become an Enterprise Frontier Safeguards (EFS) platform, so that it can offer customer-controlled storage for retained prompts and responses.

Anthropic reviews the application, and the AWS CLI (2.42.0 or later) reports where it stands:

```bash
aws bedrock get-trusted-access-program \
  --program-identifier anthropic-efs-platform \
  --region us-east-1
```

The application is approved when the returned status is `eligible`. The identifier to query is `anthropic-efs-platform`, the platform program, and the Region is `us-east-1`. Once `eligible` appears, the team moves on to turning off EFS and Enterprise Data Controls for the account, which could also end that account's zero data retention, and then to enrolling.